A report covering both plugin activity and connector activity in an organization needs two separate calls in the Anthropic Go SDK. Plugin activity arrives as paged `anthropic.AnalyticsPluginActivity` items from GET `/v1/organizations/analytics/plugins`, which `client.Organization.Analytics.Plugins.List` requests. Connector activity arrives as paged `anthropic.AnalyticsConnectorActivity` items from GET `/v1/organizations/analytics/connectors`, which `client.Organization.Analytics.Connectors.List` requests. The two methods have their own params types.

```go
// client is the SDK client, ctx is a context.Context
var pluginQuery anthropic.OrganizationAnalyticsPluginListParams
plugins, err := client.Organization.Analytics.Plugins.List(ctx, pluginQuery)

var connectorQuery anthropic.OrganizationAnalyticsConnectorListParams
connectors, err := client.Organization.Analytics.Connectors.List(ctx, connectorQuery)
```